Entries in `verdicts` judge individual messages within a Safety Case response file, your team's written findings in Enterprise Frontier Safeguards (beta). Each entry has an `item_id` and a `determination`, and a `violation` entry can also have a `policy_category`. The list is optional but can never be `null`. It may skip some messages. Every `item_id` has to belong to the Safety Case, and none can repeat.

```json
"verdicts": [
  {
    "item_id": "msg_01XFDUDYJgAACzvnptvVoYEL",
    "determination": "violation",
    "policy_category": "cyber"
  }
]
```